Linked billing's supported models, for the beta on the Claude API in which customers' own organizations pay for a product's usage, are grouped here by family.

- Haiku: `claude-haiku-4-5-20251001`, `claude-haiku-5-5`
- Sonnet: `claude-sonnet-4-6`, `claude-sonnet-5`, `claude-sonnet-5-5`, `claude-sonnet-5-6`
- Fable: `claude-fable-5`, `claude-fable-5-1`, `claude-fable-5-2`
- Mythos: `claude-mythos-preview`, `claude-mythos-5`, `claude-mythos-5-1`, `claude-mythos-5-2`
- Opus: `claude-opus-4-5-20251101`, `claude-opus-4-6`, `claude-opus-4-7`, `claude-opus-4-8`, `claude-opus-5`, `claude-opus-5-5`, `claude-opus-5-6`